A default block plus an aliased block is the layout the Anthropic Terraform provider uses when organization resources and Managed Agents resources share a configuration on the Claude API. Each block gets only the access it needs. The default block has no alias and serves every resource lacking a `provider` line. Each organization resource or data source names the aliased block, as in `provider = anthropic.admin`. Managed Agents resources on the default block go in the workspace where its credential acts, and that workspace must exist before you plan.